**Am I right that the hiring-screener's ranking is supposed to flag trade-offs, not only list scores?**

Yes. The gotchas file (a list of failure modes) for the hiring-screener skill in Anthropic's small-business plugin shows this "good" example, written with sample candidates:

```
"Ranked by the rubric: Marcus 89, Dana 84, Priya 81. Evidence on each below.
Dana scores lower on rooftop specifically but higher on customer contact,
which you weighted at 20 — worth a look if that's the bigger gap on the crew."
```

It gives the rubric scores first, then points out that Dana, who ranks second, scored higher on customer contact, a criterion the owner weighted at 20. Whether that is the bigger gap on the crew is left for the owner to judge.